**For a model migration, can't I just use the old model's answers as ground truth?**

*We're moving our Claude app to a new model. The current one works fine, so I saved its outputs as the expected answers and score the new model on how closely it matches.*

That setup measures resemblance to the old model. When gold outputs (the expected answers) are derived from a model under comparison, and especially from the incumbent in a migration, reference-match scoring rewards imitation of that model. A different answer can be marked down simply for being different.

There are two remedies. Prefer a rubric judge, which grades against stated criteria, or a pairwise judge, which compares two outputs. Alternatively, have a person verify a sample of the gold outputs before you score against them.